**`target_amount` and `threshold_amount` on `prepaid_auto_recharge_updated`**

`target_amount` and `threshold_amount` are fields on the `prepaid_auto_recharge_updated` activity, which the Claude Compliance API (`GET /v1/compliance/activities`) records when auto-recharge settings are updated for an API prepaid organization. `target_amount` holds the target recharge amount, while `threshold_amount` holds the amount that triggers a recharge. Both values are numbers expressed in minor units. Each field is optional and nullable, so an activity may omit it or return null.